**Anthropic support and doubly archived Linked billing apps**

Anthropic support is the route for one specific Linked billing failure in the Claude Platform OAuth beta. An app depends on an operator service account, which bills linked customers, and on a default workspace, where requests with customers' own access tokens run. When the operator service account is archived and the default workspace is archived too, the Claude Console can't select a new service account. The developer must [contact support](https://support.claude.com/en/articles/9015913-how-to-get-support) in that situation.